Combined filters in Claude Code agent view (research preview) narrow the session list by several conditions at once. Start the dispatch input, the field at the bottom of the `claude agents` screen, with `a:`, `s:`, `n:`, or `o:`, then add more filters separated by spaces. Only sessions that match all of them remain:

```text
s:blocked a:reviewer
```

This example lists the `reviewer` sessions that are waiting on you. While a filter is active, collapsed groups expand to show their matches and one match is selected, so `Enter` opens it. Clearing the input removes the filter and collapses those groups again.